A cost or capacity estimate built for Claude Fable 5.1 needs no new numbers when a verified organization switches to its Mythos counterpart, because the specifications and prices are identical. That counterpart is Claude Mythos 5.1, model ID `claude-mythos-5-1`. It is the same model as Claude Fable 5.1, with availability limited to organizations that Anthropic has verified through programs such as the Cyber Verification Program.